A champion in a Claude rollout carries six expectations. Each champion builds 2–3 starter skills for the team, helps the team audit workflows and generate use case ideas, and runs a skills workshop. The champion also owns and maintains the department's plugins (packages of skills and connectors) and identifies when a sub-team needs its own, for example Marketing vs. Demand Gen. Finally, the champion surfaces what is and is not working in the champions channel and does a quarterly curation review of the department's skills.